A computer science student named Tomás keeps pasting his secret key into a notebook cell and deleting it again before he shares his work. He would like the key to live somewhere outside the code.

The Claude Cookbook's Python notebook on memory and context management with Claude Sonnet 4.6 already works that way. It needs a `.env` file, a small text file of environment variables, placed in the notebook's own directory. Tomás creates it by copying the template:

```bash
cp .env.example .env
```

Next he edits `.env` and adds his `ANTHROPIC_API_KEY`, using an Anthropic API key from https://console.anthropic.com/. The notebook reads the file through the `python-dotenv` package, whose `load_dotenv()` function loads the environment variables:

```python
from dotenv import load_dotenv

load_dotenv()
```

With the file in place, no notebook cell has to contain the key itself.